A travel planner has half a dozen tabs open while comparing options for a client, and he has to leave his desk before the work is finished. He wants help that spans those tabs and a conversation he can pick up later on his phone. Claude in Chrome supports this pattern: he gives Claude a task in the browser, works across tabs, and then continues the same conversation in the Claude desktop, mobile or web apps. One limit matters for his plan. As of its general availability on August 26, 2026, Claude in Chrome itself did not yet run on mobile, so the phone is where he continues the conversation, in the Claude mobile app.